**First time doing this. I run the cluster but I'm not an Owner in claude.ai. Where do the revocations happen after we fix our Claude Enterprise MCP tunnel's ID, and can I do them myself?**

They are an Owner's job, meaning someone with the Owner or Primary Owner role. That person opens tunnel pages from **Organization settings > Tunnels** in claude.ai, and up to two pages are involved:

- The correct tunnel's page, to revoke the setup tokens obtained for it, under **Setup tokens**.
- The wrong tunnel's page, if another tunnel was involved, to revoke the tokens and the certificate authority (CA) used there.

On the wrong tunnel, the Owner keeps each token or CA that one of its installs still uses.